**Sample staff announcement: Claude in Slack is moving to approved channels**

*An IT team at a Claude Enterprise organization could send a note like this one before restricting Claude Tag. The team manages channels with the Claude Tag API, which is in beta and limited to Claude Enterprise.*

Hello everyone,

Today, anyone in our Slack can invite Claude to a public channel. We are changing Claude Tag, the feature that brings Claude into Slack, so that Claude is on in channels we have approved and off by default everywhere else.

**If your channel relies on Claude, tell us now.** The switch turns Claude off in channels that are actively using it. We therefore enable all approved channels first and change the default only after that.

**List the access that your channel needs.** Claude Tag groups access into Bundles, each a named set of access. We attach your Bundles right after setting up your channel with `enabled` set to `true`, so that Claude has its tools from its first session with you.

**Inviting Claude later won't be enough.** Once the default is off, a channel that Claude is newly invited to inherits that default, and Claude remains off there. Ask us for approval instead.

**Group direct messages are affected.** The same steps turn Claude off in group DMs.

**One-to-one direct messages are outside this change.** The steps we are following don't cover them. If we decide to limit those as well, we will follow "Limit Claude Tag to specific channels" in the Claude Tag documentation and announce it separately.

Thanks,
IT